**Design note: an onboarding job for Claude Enterprise**

This job invites new staff to a Claude Enterprise (claude.ai) organization using the Admin API and an Enterprise Admin API key.

**Precondition.** The job applies only where users are not provisioned automatically. If the identity provider provisions them through JIT or SCIM, the API cannot create invites. Identity-provider ownership affects groups too: one with `source_type: "scim"` is readable, but renaming it, deleting it or editing its membership returns 400. The job modifies only `direct` groups, which were made in claude.ai organization settings or through the API.

**Duplicates.** `POST /v1/organizations/invites` answers 400, naming the existing resource, when the address has a pending invite or is already a member. To skip addresses with open invites, the job first requests `GET /v1/organizations/invites` with `statuses[]=pending`, using `read:members`. Results arrive most recent first. The parameter repeats once per state, and omitting it also returns `accepted` and `expired` invites.

**Seats.** On plans with a finite seat pool, the job has no say in tiers. The lowest tier with availability supplies the seat, and no request parameter selects one. An exhausted pool produces a 400 and no purchase, so the job alerts an administrator to add seats in plan management before it retries.

**Cancellations.** `DELETE /v1/organizations/invites/{invite_id}`, with `write:members`, disables the emailed link of a `pending` invite. The job never sends it for `expired` or `accepted` invites, since both return 400. For accepted ones, it removes the member.